**`coordinator` for every agent?**

*Rolling self-hosted Claude Managed Agents back from 0.20.0. My script would set every `multiagent_20261001` agent to `coordinator`. Correct?*

Only for agents that have subagents. The fix depends on the agent:

- With subagents, change the agent's `multiagent` type from `multiagent_20261001` to `coordinator`.
- Without subagents, remove `multiagent` instead.

Have your script check for subagents and branch accordingly, and run it while 0.20.0 is still up, before you redeploy the older release. An agent left on `multiagent_20261001` doesn't carry over cleanly, because the old release refuses its sessions or drops its subagents.